**Q: New to Actions here. In the Claude Code workflows for Bedrock, Agent Platform or Foundry, what makes Claude wake up when someone types @claude, and who can set it off?**

The example workflows for Claude Code GitHub Actions listen for three events: a new issue comment, a new pull request review comment, and a newly opened issue. A job-level `if` then checks for `@claude` in the comment body, or in the issue's body or title.

```yaml
on:
  issue_comment:
    types: [created]
  pull_request_review_comment:
    types: [created]
  issues:
    types: [opened]

jobs:
  claude-pr:
    if: |
      (github.event_name == 'issue_comment' && contains(github.event.comment.body, '@claude')) ||
      (github.event_name == 'pull_request_review_comment' && contains(github.event.comment.body, '@claude')) ||
      (github.event_name == 'issues' && (contains(github.event.issue.body, '@claude') || contains(github.event.issue.title, '@claude')))
```

On a public repository, a comment with the trigger phrase from any user starts the workflow. The action rejects commenters without write access only after the credential steps have run.